# Briefing for estimators: what reaches Gate 3

Gate 3 is the point at which an estimator rules on a geometry estimate, the description of a part that passes from `rfq-to-quote` to `quote-build` in the claude-for-manufacturing plugin (anthropics/claude-plugins-official). The skill always emits the estimate as `draft`, and only the estimator changes that status.

**The operation list.** The required `operations` list is the plant's proposed way to make the part. Hours are derived from it only after it is confirmed at Gate 3. Each entry carries `op_seq`, `description`, `machine_class`, `setup_seq`, the `features` it cuts, an `outside_process` boolean, `assumptions` and `source_ref`. A null `setup_seq` marks an operation off the machine.

**Inferred datums.** A datum's required `basis` is `stated` if the drawing identifies its feature. It is `inferred` if the drawing only references the datum and the feature was assigned from the dimension scheme. All inferred datums are shown at the gate. In the contract's example, PN-4471-B Rev 2, datum A is identified on the drawing, while B and C are inferred.

**Open items.** The `questions_for_estimator` list gathers inferred datums, operation-list assumptions and anything else that needs a ruling. The `unreadables` list says what could not be read, where and why it matters. Both are required and may be empty, and an empty `unreadables` list means that everything was read. The required `tolerances` list holds every tolerance read.

**Cost-down ideas.** Optional `cost_down_proposals` (`idea`, `why`, `what_it_would_change`) are internal only. They never go on the customer quote and are never offered to the customer. Proposing a design change back is a different workflow with its own gate, and it is not built.

**Failed runs.** If `document_integrity.result`, the check for unrequested geometry in the Fusion document, is `foreign_geometry`, the step failed. That estimate only reports the failure and is not usable.